# Why Longer Runtimes Were Not Enough for Genspark's First Product

Genspark emerged from stealth in mid-2024 as an AI search product, and the label imposed a time limit. Co-founder and CTO Kay Zhu told Anthropic: "If we positioned the product as search, it needed to return to the user in one second, or at most ten seconds." He considered that window too short for meaningful work. The team therefore kept extending the runtime, first with parallel search and then with asynchronous deep research, meaning background work that ran for several minutes and then emailed the user a finished analysis.

Each extension let Genspark take on harder problems. Anthropic's customer story describes a paying user who compared credit cards against a long list of personal criteria. A traditional search engine cost that user a week. Genspark's asynchronous agent, handed the same question, delivered the same conclusion in 15 minutes.

Underneath, however, the product was a directed graph of predefined workflow nodes. Although this design had carried Genspark to millions of users, it was reaching a ceiling. "It was too rigid," Zhu said. "It often broke on edge cases." Simple questions passed through too many steps, while hard questions met walls that the workflow did not know how to route around.

Zhu connected the problem to a pattern across the search field. Satisfaction with search, he noted, has hovered around 80% for a decade, no matter how much better the underlying systems get. The reason is that users adapt: as a system handles more, they ask harder questions, and the satisfaction rate stays flat. Genspark was seeing the same pattern in its own product.